**What a workload tells Okta when it asks for a token**

Asking Okta for the JWT that federates a workload to the Claude API means stating the grant, the scope, the kind of proof and the proof itself. All four travel as form data in a POST to the authorization server's issuer URL followed by `/v1/token`. The grant is `client_credentials`, sent in `grant_type`. A scope such as `anthropic.access` goes in `scope`. The proof is an RFC 7523 JWT signed with the Okta app's private key, sent in `client_assertion`, and its kind, `urn:ietf:params:oauth:client-assertion-type:jwt-bearer`, goes in `client_assertion_type`.